A data engineer at a fish farm has a tool that reads tank sensors. She has two questions: how to state who may invoke it, and how to make sure its inputs match the schema she wrote.

A custom tool in the Claude beta Messages API has an optional field for each. The `allowed_callers` array takes any of four values: `"direct"`, `"code_execution_20250825"`, `"code_execution_20260120"` and `"code_execution_20260521"`. The `strict` boolean, when true, guarantees schema validation on tool names and inputs.

```json
{
  "name": "read_tank_sensor",
  "allowed_callers": ["direct", "code_execution_20260120"],
  "strict": true,
  "input_schema": {
    "type": "object",
    "properties": {"tank_id": {"type": "string"}},
    "required": ["tank_id"]
  }
}
```

This definition lists two of the four callers and turns validation on. Both fields can be omitted, and a tool can use one without the other.